**Changing `deploymentOrganizationUuid` leaves data behind**

`deploymentOrganizationUuid` ("Organization UUID") sets the UUID under which Claude Desktop on 3P (third-party deployments) stores users' local data. Because storage is tied to this value, changing it leaves data behind. Sessions, skills and plugins that were stored under the previous UUID stay there and do not move to the new one.